A conference organizer is putting together a panel on how large firms bring the most advanced AI into their work without loosening their controls. She wants to read a senior executive's published views before choosing speakers. One fitting piece is the Claude "Perspectives" article dated November 23, 2026, titled "KPMG's Todd Lohr on AI when your data is also your clients' data." In it, Anthropic interviews Todd Lohr, KPMG US Vice Chair and Head of Client Technology & Innovation, about adopting frontier AI and building safeguards at the same time. For her speaker notes, the article supplies his background: Lohr focuses on bringing AI to clients through products and platforms, and he has worked on KPMG's AI capabilities for more than a decade.